`validate-plugins` is a composite GitHub Action kept in the repository anthropics/claude-plugins-community, under `.github/actions/validate-plugins`. It provides canonical CI validation for Claude plugin marketplace repositories. Every check runs inside this one action, and it is designed to be dropped into any `*-plugins` repo unchanged, without being edited for the repository that adopts it.